At https://platform.claude.com/docs/en/about-claude/model-deprecations, the "Model deprecations" page of Claude Platform covers every Claude model. For each one it gives the lifecycle status and the retirement commitment. Claude Sonnet 5.5 illustrates the two kinds of information: its status is Active (legacy), and its retirement will come not sooner than September 28, 2027.